**Getting, updating or deleting a single channel in the Zoom Team Chat API**

Reading a channel (GET), updating it (PATCH) or deleting it (DELETE) can be done on either of two paths in the Zoom Team Chat API. The path with a user ID, `/chat/users/{userId}/channels/{channelId}`, carries the operations `getChannel`, `updateChannel` and `deleteChannel`, and is tagged Chat Channels (Account-level). The shorter path, `/chat/channels/{channelId}`, carries `getUserLevelChannel`, `updateUserLevelChannel` and `deleteUserLevelChannel`, and is tagged Chat Channels. Both sets appear in `references/team-chat.md`, the endpoint inventory of the Zoom plugin in anthropics/knowledge-work-plugins.